Everything inside a workspace is affected once its retention setting changes, which shapes how an organization on Legacy ZDR (a zero data retention arrangement other than Enterprise Frontier Safeguards ZDR) adopts Claude Opus 5.6. If that arrangement excludes the model, calls to `claude-opus-5-6` are made from a workspace where 30-day retention has been enabled. Workloads that still need Legacy ZDR don't belong there. They are kept in another workspace and use a model with no retention requirement.